**Which ID goes first when removing a workspace from a federation rule?**

*In the Anthropic Python SDK I call `list` and `add` on a rule's workspaces with the rule ID first. I assumed `remove(federation_rule_id, workspace_id)` follows the same pattern.*

It doesn't. The signature is `remove(workspace_id, *, federation_rule_id)`, which puts the workspace ID first and makes the rule ID keyword-only, meaning that you must pass it by name:

```python
result = client.organization.federation.rules.workspaces.remove(
    workspace_id,
    federation_rule_id=federation_rule_id,
)
```

The request is DELETE /v1/organizations/federation_rules/{federation_rule_id}/workspaces/{workspace_id}, and the result is a `WorkspaceRemoveResponse`. You're right about the sibling methods: `list` and `add` on `client.organization.federation.rules.workspaces` do lead with `federation_rule_id`.